"You calibrating the system" is one of five roles in AI Fluency for Scientists (beta), a Claude Academy course. Here the AI does the whole workflow, but it doesn't know what good looks like on the hard cases. The scientist therefore reviews the hardest cases and explains what the AI got wrong. Like the other four roles, it leaves the scientist accountable for the work.